Prototyping time dropped 97% at a large software company in North America, according to Anthropic's enterprise page, which also reported 30+ concurrent agent tasks from a single task board. The company itself described 12 hours of prototyping work collapsing into about 20 minutes. These results are listed for a customer of Claude Managed Agents.